**Q: I want MCP clients to know how fresh a resource is. I was going to send a Unix timestamp as a number. Where does it go?**

Use the `lastModified` field of `Annotations`, but send a string instead of a number. In the Model Context Protocol (MCP) 2026-07-28 schema, `Annotations` holds optional hints for the client, and `lastModified` is the moment the resource was last modified, written as an ISO 8601 formatted string:

```json
{ "lastModified": "2025-01-12T15:00:58Z" }
```

Examples of what the value can represent are the last activity timestamp in an open file and the timestamp when the resource was attached. The field is declared as `lastModified?: string`, so you can leave it out.